A developer who uses structured outputs or strict tool use on the Claude API expects the output to conform to a schema, yet in rare cases it might not. On models later than Claude 5.5, the Messages API can flag that situation through `stop_reason`, the field that explains why generation ended. The value that marks the schema mismatch is `schema_enforcement_failed`.